A design agency adapted Anthropic's AskUserQuestion HTML previews demo, a TypeScript branding assistant on the Claude Agent SDK, for client workshops. Clients like the final plan and then want to add "actually make the purple darker" or "show me that with a serif instead". By then the session has ended, and Rafael, the agency's developer, keeps rerunning it from scratch.

The demo is one-shot by design: a single prompt goes in, Claude asks its questions, presents a plan and stops. For follow-up chat, Rafael should switch to the SDK's streaming input, which lets the user keep talking after the final plan.

The change is contained. His `canUseTool` handler, the server callback that forwards `AskUserQuestion` calls to the browser and waits for a pick, remains as it is. Only the way he feeds prompts in changes.